**Three Claude Science results compared**

Claude Science, Anthropic's research product, searches scientific databases, runs hours-long analyses and GPU jobs on a researcher's own computing clusters, and converts raw data into reproducible figures, each supplied with the code that made it so that the path to the result can be checked. In its announcement of December 15, 2026, Anthropic cited three uses from different fields.

| | Astrophysics | Chemistry | Physics |
|---|---|---|---|
| Task | Build the first full-sky ultraviolet map | Process and interpret raw data files | Compute a scattering amplitude |
| Starting point | Surveys that each cover only part of the sky | A routine quality-control sample | A simple prompt |
| Outcome | Surveys combined and calibrated, and the roughly one-third of the sky never observed was predicted | Purity measured at 96.4% | Nine loops, one past the previous record |
| Time | Several days | Under 25 minutes | Not given |
| Point of comparison | Weeks by hand | The lab's own processing, at 96.33% | Verified by a physicist who helped set the previous record |

The three cases are measured in different ways. For the ultraviolet map, Anthropic compared the time taken, setting several days against weeks of manual work. For the chemistry sample, it compared numbers and reported that the results matched the lab's own processing. For the amplitude, it pointed to a check by an expert who had been involved in the earlier record. All three accounts are Anthropic's own descriptions of the work.